A data engineer has an agent running on Anthropic's servers, and it is paused waiting for permission to use a tool. She wants to watch it from her terminal and approve the call herself.

With `ant` 1.32.0 or later, Anthropic's command-line tool attaches an interactive terminal to a Claude Managed Agents session:

```bash
ant beta:sessions connect <session_id>
```

Once connected, she can follow the session live, send it messages, interrupt it, and allow or deny the tool calls that are waiting. Adding `--web` opens the Console session viewer from a local server instead of the terminal view.

The command needs a real terminal, so it is the wrong choice for automation. If she later scripts this job, the script should use `ant beta:sessions:events stream` to read events and `ant beta:sessions:events send` to send them.